**Scripting where monitoring data goes**

An observability engineer at a media company keeps all her configuration in code. One piece is missing: the list of endpoints that receive her Anthropic organization's monitoring data.

Those endpoints are telemetry destinations. In the Anthropic Python SDK they are managed with `client.organization.telemetry_destinations`, where `**params` means request parameters passed as keywords:

- `create(**params)`: POST /v1/organizations/telemetry_destinations
- `retrieve(destination_id)`: GET /v1/organizations/telemetry_destinations/{destination_id}
- `update(destination_id, **params)`: POST /v1/organizations/telemetry_destinations/{destination_id}
- `list(**params)`: GET /v1/organizations/telemetry_destinations
- `delete(destination_id)`: DELETE /v1/organizations/telemetry_destinations/{destination_id}

The first three return a `TelemetryDestination`. Listing returns the paginated `SyncPageCursor[TelemetryDestination]`, and deleting returns a different type, `DeletedTelemetryDestination`.

```python
# client is the Anthropic Python SDK client
existing = client.organization.telemetry_destinations.list()
one = client.organization.telemetry_destinations.retrieve(destination_id)
gone = client.organization.telemetry_destinations.delete(destination_id)
```

Her sync script lists what exists, then creates, updates or deletes destinations to match her files.